**Pull request: stop hardcoding rate limit IDs in the provisioning script**

**Problem.** Our Python script changes workspace limits through the Claude Rate Limits API (Admin API) and stored one `rate_limit_id` as a constant. We now manage a second organization. These IDs, which identify a rate limit group, differ among organizations, so the lookup has to happen in each one.

**Change.** The script resolves the ID at run time, using a client that holds the target organization's Admin API credentials.

```python
def apply_plan(client, workspace_id, model):
    entries = client.organization.workspaces.rate_limits.list(
        workspace_id,
        include_inherited=True,
    )
    for entry in entries:
        if entry.models and model in entry.models:
            updated = client.organization.workspaces.rate_limits.update(
                entry.rate_limit_id,
                workspace_id=workspace_id,
                limits=[
                    {"type": "requests_per_minute", "value": 2000},
                    {"type": "input_tokens_per_minute", "value": None},
                ],
            )
            for limit in updated.limits:
                print(limit.type, limit.value)
            return
```

**Notes for reviewers.**

- `include_inherited=True` makes the list cover every applicable limit, not only the workspace's overrides (its own stored values). Iteration fetches further pages automatically, so there is no paging code.
- That listing has an entry for each group that applies to the workspace and has an organization-level value, even with nothing overridden. A model group applies when the workspace can access at least one of its models.
- The `entry.models` guard is needed because a `batch` group arrives with `models: null`, carrying for example an inherited `enqueued_batch_requests` limit.
- The single `update` call sets the requests-per-minute override to 2,000 and clears the input-token override. It returns the group's entry, and we print `limit.type` and `limit.value` from it.

**Not covered.** Claude Platform on AWS, where setting workspace rate limits is not available.